**Opt-in versus hidden: which plugin value is which?**

*I want one company plugin that people install only if they ask for it, and another nobody sees yet. What values does Claude Enterprise use?*

Use `available` for the first and `not_available` for the second. The full set of installation settings for an organization-owned plugin, ranked from most to least permissive, is:

1. `required`: installed, and cannot be removed
2. `auto_install`: installed, and can be removed
3. `available`: can be installed on request
4. `not_available`: hidden

In the Plugins API these values travel in fields named `installation_preference`. On the plugin and marketplace objects you will see them as `organization_installation_preference` and `default_installation_preference`.